`ZoomCCIInterfaceType`, `ClientEvent`, `IMStatus`, `CCServerType` and `VideoPreviewOption` are the enums of the Zoom Contact Center Android SDK recorded in the Android Reference Map. This map belongs to the contact-center skill of the Zoom plugin, a partner-built Claude plugin in the GitHub repository anthropics/knowledge-work-plugins. The first name is written with a double I, as `ZoomCCIInterfaceType`, while the core type `ZoomCCInterface` in the same map has a single I.